**Isn't content near the end of the transcript fair game to overwrite? It's not really "history."**

Once later thinking depends on it, it is history. With preserved thinking on Claude API models such as Claude Fable 5.1, a `thinking` block's `signature` records every message before that block. Re-rendering tail state each turn, such as a progress note, alters what was recorded. So does injecting a per-turn reminder and stripping it on the next request. Both are Tier 2 (fixable) causes, and the remedy is the append-only recipe: leave what you already sent unchanged. For tail state, send the updated version as a new turn instead of rewriting the old one. After that single change, the break does not recur.